An owner who wants a content brief in Canva gets a fresh Canva Doc on every run, created via the Canva connector, named with the date, and with any tables converted to lists. One who prefers Notion gets a page created via that connector at a named destination, with nothing overwritten. Plain files are also possible, as DOCX or markdown. All four forms carry the same 30-day brief, and they correspond to the docx, md, notion and canva output preferences honored by the content-strategy skill in Anthropic's Small Business plugin.